**Five possible statuses per region, per control**

Status is tracked region by region, and separately for keys and for buckets, in the beta Google-managed data controls API for Claude on Google Cloud's Agent Platform. For either control, a region is in one of five states; three of them are not configured, pending and active. The `type` field shows which state holds. For the customer-owned `storage` control the status type is `BetaGoogleManagedStorageRegionStatus`, and for the customer-managed encryption key control, `cmek`, it is `BetaGoogleManagedCMEKRegionStatus`.